# How to Add Auto-Refresh Middleware for Zoom User Tokens

The token-lifecycle guide in the OAuth skill of the partner-built Zoom plugin (GitHub repository anthropics/knowledge-work-plugins) recommends an auto-refresh middleware for Zoom's User OAuth and Device Flow. An access token authenticates API calls, and a refresh token obtains a new access token without asking the user to authorize again.

**1. Load the tokens.** Read the user's `access_token`, `refresh_token` and `token_expiry` from the database.

**2. Check the time left.** Refresh when fewer than 5 minutes (300000 ms) remain. The guide says to refresh before expiry and not to wait for an API 401 error as the trigger.

**3. Send the refresh request.** POST form-encoded `grant_type=refresh_token` and `refresh_token` to `https://zoom.us/oauth/token`, with a Basic header built from `CLIENT_ID:CLIENT_SECRET` in base64.

**4. Save the response.** It holds a new `access_token`, a new `refresh_token` and `expires_in` (3600 seconds, one hour). The example converts that to a millisecond timestamp.

**5. Pass the token on.** Set `req.zoomToken`, then call `next()`.

```javascript
const tokenMiddleware = async (req, res, next) => {
  const userId = req.session.userId;
  let { access_token, refresh_token, token_expiry } = await getUserTokens(userId);
  const now = Date.now();
  const expiresIn = token_expiry - now;

  if (expiresIn < 300000) {
    const response = await axios.post(
      'https://zoom.us/oauth/token',
      qs.stringify({
        grant_type: 'refresh_token',
        refresh_token: refresh_token
      }),
      {
        headers: {
          'Authorization': `Basic ${Buffer.from(
            `${CLIENT_ID}:${CLIENT_SECRET}`
          ).toString('base64')}`,
          'Content-Type': 'application/x-www-form-urlencoded'
        }
      }
    );
    const { access_token: new_access_token, refresh_token: new_refresh_token, expires_in } = response.data;
    await updateUserTokens(userId, {
      access_token: new_access_token,
      refresh_token: new_refresh_token,
      token_expiry: now + (expires_in * 1000)
    });
    access_token = new_access_token;
  }

  req.zoomToken = access_token;
  next();
};
```